Cloud resources, in the setup of Enterprise Frontier Safeguards (EFS, beta) on Claude Platform on AWS, are your storage buckets and encryption keys. They are added for the organization. Open the Data retention page of the Claude Console at `platform.claude.com/data-controls/retention` and select **Organization** at the top. Register keys under **Encryption keys**, and add buckets through the **Connect storage** dialog. A bucket is available to workspaces once **Test setup** passes.